A long-running pod does not need its own code to notice that a projected identity token has rotated. With Workload Identity Federation for the Claude API, the Anthropic SDK loads the JWT from disk for every exchange, so whichever token is in the file at that moment gets presented. Kubernetes rotates service-account tokens well ahead of `exp`, their expiry claim, and the SDK picks up each replacement. The path it rereads comes from the environment variable `ANTHROPIC_IDENTITY_TOKEN_FILE`.